`com.anthropic.client` and `com.anthropic.client.okhttp` are the import prefixes for the client types of the Claude API Java SDK, `AnthropicClient` and `AnthropicOkHttpClient`. Message request and response types are kept elsewhere, under `com.anthropic.models`: non-beta ones in `com.anthropic.models.messages` and beta ones in `com.anthropic.models.beta.messages`. These two lines put the client types in scope:

```java
import com.anthropic.client.*;
import com.anthropic.client.okhttp.*;
```